**Q: Our company manages Claude through Claude Enterprise on claude.ai. Do I need a different type of credential for each management API?**

One type covers them. In a Claude Enterprise organization, both the Admin API and the Compliance API take an Enterprise Admin API key, and the same goes for every other API listed on the Enterprise Admin API key scopes page. What a given key can reach depends on its scopes, the permissions you select when you create it.

Claude Console organizations (`platform.claude.com`) work differently: they use a Console Admin API key or a token with the `org:admin` scope. Note too that an Admin API key manages and reports on an organization and can't call Claude.